A front-end developer receives a link to a recording that a teammate made of a failing form. He wants his code editor to have everything from that session, the video as well as the technical record behind it.

The recording was made with Jam, a screen recording tool listed in the Claude Marketplace. The listing describes Jam's MCP, its connection between recordings and developer tools, as "the fast lane between Jam recordings and your dev tools."

The step is short. He drops the Jam link into VS Code, Cursor, Windsurf or Claude. According to the listing, the whole recording then arrives pre-packaged, with video, console, network and logs included. He works in Cursor, one of the four tools named, so the link goes there.